A junior lawyer is told that the chief executive wants a short briefing on an open workplace investigation by Friday. He goes to request one and realizes that nobody has written up the investigation yet.

The `investigation-summary` skill, which belongs to the Employment Counsel plugin (`employment-legal`) in Anthropic's claude-for-legal GitHub repository, covers this case. The skill drafts its HR, leadership and outside counsel summaries from the privileged investigation memo. When that memo is absent, its instruction to Claude reads: "If no memo exists yet, offer to draft the memo first."

So when the lawyer types the command below for a matter that has no memo, the skill directs Claude to offer to draft the memo ahead of the summary:

```
/employment-legal:investigation-summary [matter name] leadership
```

Whatever the plugin produces is a draft for attorney review.